**Restrictions on `order_by` values**

Some `order_by` values on `GET /v1/organizations/analytics/users`, the Claude API's beta List User Activity endpoint (Claude Enterprise, `read:analytics` scope), are conditional. `last_activity_date` can be used only with `starting_date`, the parameter that opens a date range. The `chat_cowork_unified_metrics` values can be used only where Chat and Cowork unified is available. With a `project_id` filter, the only supported metrics are `chat_metrics.message_count`, `chat_cowork_unified_metrics.chat.message_count` and `last_activity_date`.

```http
GET /v1/organizations/analytics/users?starting_date=2026-03-01&order_by=last_activity_date
```